To define a new agent through the Claude API, send an HTTP `POST` with a JSON payload to the path `/v1/agents` on `api.anthropic.com`. Add the header `anthropic-beta: managed-agents-2026-04-01` each time, because this part of the API is still in beta and that header value is mandatory. The operation is named Create Agent, and it belongs to Managed Agents.

```bash
-H 'anthropic-beta: managed-agents-2026-04-01'
```